The QuickDesign CLI skill gives this example of a call to Seedance 2.0 R2V, the reference-to-video model, for a UGC (creator-style) video. It passes product, avatar and scene photos as three separate references, sets the aspect ratio to 9:16, the duration to 12 and the resolution to 1080p, and names `seg1.mp4` as the output. The prompt refers to the photos by label and ends with the lines against music and on-screen text.

```bash
quickdesign video generate --provider seedance \
  --reference-image product.jpg \
  --reference-image avatar.jpg \
  --reference-image scene.jpg \
  --aspect-ratio 9:16 --duration 12 --resolution 1080p \
  -p '@Image2 in @Image3, holds @Image1 toward camera. She says: "..." No music score. No subtitles or on-screen text.' \
  -o seg1.mp4 --wait
```